**`permissionMode` when omitted (TypeScript Claude Agent SDK 0.3.302)**

`permissionMode` is the session option in the TypeScript Claude Agent SDK that selects the permission mode a session starts in. Version 0.3.302 changed what happens when the option is left out. On third-party providers, with telemetry off, or on a fresh install, a session with no `permissionMode` began starting in `default` mode. Any one of those three conditions was enough. A host that wanted auto mode under those conditions had to request it explicitly:

```ts
permissionMode: 'auto'
```